**I thought a suspension was all or nothing. If one of our users does something seriously harmful, does the entire company lose Claude?**

Not necessarily. Under Enterprise Frontier Safeguards (beta), a suspension can be scoped as tightly as one user or one user profile. If you send a user profile with your messages, the Safety Case (the report your team reviews) can name that profile.

Suspension is meant for a rare situation: automated safety monitoring has found clear, intentional harm. Anthropic can then suspend access to limit further harm while you investigate, so it can happen before you have finished your review. A suspension of the whole organization is also possible.